A developer building Fastly Compute apps in Rust can add the `falco` and `viceroy` skills for their coding agent, and after installation those skills activate automatically based on context. Fastly gives this as an example of picking individual skills to suit a workflow, which is how users install the skills of its Claude marketplace plugin, the Fastly Agent Toolkit.